Business questions about data often reach an analyst as a Teams message or an email, and the asker expects the response in the same place. Claude Cowork can fetch the stakeholder's question from either channel and write its answer back in the form of a reply. The connection that makes both directions possible is the Microsoft 365 connector.